The Claude API doesn't remember earlier messages in a conversation. People who chat with Claude inside an app still expect it to recall what they said a moment ago, so that job falls to the app. Each time the user writes something new, the app sends Claude the whole conversation: every earlier message along with the new one. An online clothing shop that answers return questions through the Claude API, for example, includes the customer's earlier description of the order with each follow-up question.